**Q: I saw something from PagerDuty in the claude.com plugin marketplace. What is it for, and do I need anything to use it?**

That listing is PagerDuty Pre-Commit Risk Score, a plugin made by PagerDuty. It looks at your pre-commit diff, meaning the code changes you have made but not yet committed, and scores it against your PagerDuty incident history. The aim is to surface deployment risk before you ship the code. You run the check with its `/risk-score` command. The listing names one requirement: a PagerDuty API key, so have one ready before you try to run an assessment.